**Q: I heard the road trip planner gets a second opinion on its itineraries. How does that work, and can I actually watch it happen?**

You can watch it in the chat. The planner agent in Anthropic's road trip planner quickstart is a `multiagent` coordinator whose roster has one entry: a reviewer agent running Opus. When the planner drafts an itinerary, it spawns the reviewer as a session thread within the same Claude Managed Agents session, messages it the draft and waits for the critique.

The exchange shows up as ordinary session events on the stream the chat already renders:

- `session.thread_created`
- `agent.thread_message_sent`, which carries the draft to the reviewer
- `agent.thread_message_received`, which brings the critique back

The coordinator roster is defined in `agents/roadtrip-planner.md`.